**A plugin points at the server: is a second submission needed?**

An author may have a plugin for Claude that already points at their own remote MCP server, and the server should be submitted to the Connectors Directory anyway. Doing so provides the organization with a dashboard, the authentication configuration and the server's details, and it makes pairing the server with the plugin possible. All of this comes from the server's own connector listing.